The `download_all_files()` helper, which comes from `file_utils.py` in the Skills Cookbook (anthropics/claude-cookbooks), overwrites existing files by default. Whenever a file already existed, the download summary displays `[overwritten]`. The cookbook's guide, skills/CLAUDE.md, notes that this behavior can be prevented with the following setting:

```python
overwrite=False
```